**Is there a way to have Claude put together a slide deck that matches our company's look?**

The Beautiful.ai plugin, listed in the Claude marketplace on claude.com, is meant for that job. It builds and edits presentations with you inside the chat. According to its listing, you describe what you need, and a designed deck appears in your workspace. That deck is made on your Brand Kit, so the result follows the brand setup you keep there. The starting input is your own description of the presentation, written in the conversation, and later edits happen in that same chat.